Hit rates between 30 percent and 98 percent are typical when batch requests share cached prompt content, and the figure depends on traffic patterns. The cache can be used in batches, but hits are best-effort only, because the Message Batches API can process its asynchronous requests concurrently and without a set order. Cost estimates should not assume a hit for every request when a batch uses prompt caching.